**Managed settings and missing skills-directory plugins in Claude Code**

Managed settings can block skills-directory plugins, which are folders in a skills directory such as `~/.claude/skills/` that contain `.claude-plugin/plugin.json`. This block is the thing to check when a Claude Code plugin of that kind goes missing silently. The pattern has three parts: the plugin sits in a skills directory, the shell command `claude plugin list` doesn't print it, and neither that output nor the in-session `/plugin` command shows an error.